# Infrastructure ticket: expose our trace receiver to the Claude API

**Requested by:** Platform engineering
**Assigned to:** Networking

We are turning on OpenTelemetry export for the Claude API. Anthropic will deliver spans (trace records of model requests and tool uses) to a *destination*, the configuration that holds our endpoint address and its authentication details. The endpoint has to exist first.

**What networking needs to provide**

1. An HTTPS URL on port 443 that speaks OTLP/HTTP (the OpenTelemetry Protocol over HTTP) and accepts protobuf encoding.
2. A hostname for that URL. The Console field takes a hostname, not an IP address.
3. A fix for the port mismatch. Our OpenTelemetry Collector still has its default OTLP/HTTP receiver port, 4318, so it can't serve as a destination yet. Two fixes are acceptable: set the receiver to accept HTTPS on 443, or place a load balancer or reverse proxy ahead of it.
4. Credentials for the endpoint, such as an API key.

**The path that will receive traffic**

We plan to enter `https://gateway.example.com/otlp` as the **OTLP endpoint URL**, since a path prefix is allowed. The Claude API appends `/v1/traces` itself, so we leave that suffix out of the field, and traces go to `https://gateway.example.com/otlp/v1/traces`. If you route traces elsewhere, send us the full URL, for example `https://gateway.example.com/custom/traces`. We will enter it as the optional **Traces endpoint URL**, which the API then uses instead. Its host must match the host of the OTLP endpoint URL.

**How requests authenticate**

The key goes in the destination's **Request headers**, which the API includes on every request to the endpoint. Please issue a credential that works as a header value, because header values are the only place for credentials. The Console stops showing those values once the destination is saved.